Streaming places an extra requirement on client-side fallback, the beta Claude Platform SDK middleware that retries refusals on listed fallback models. To carry a stream on to a fallback model, the middleware must have a credit token, and not every refusal comes with one. Without the token, the stream closes on the refusal while untried models remain. Send the request again without streaming, or deal with the refusal in application code. Which cases are affected depends on the SDK.